GleanMark is a plugin listed in the Claude marketplace on claude.com. Its listing describes it as offering "Live USPTO trademark search, conflict screening, and TTAB and office-action research across 14M records." TTAB is short for the Trademark Trial and Appeal Board. Once the plugin has been added, Claude can use it to search U.S. trademark filings live, screen a name for conflicts, and research Board proceedings and office actions.